**Q: The "Platform features" eligibility table supposedly covers both the Messages API and Claude Managed Agents, so a "Yes" there counts for both, right?**

That's a misreading. The table's list contains features that relate to both the Messages API and Claude Managed Agents, and some of them are available in only one of the two. Its ratings, though, give each feature's eligibility in the Messages API only.

Take data residency (`/v1/messages` with `inference_geo`): it's "Yes" for zero data retention (ZDR) and "Yes" for HIPAA, and that describes Messages API requests. In Claude Managed Agents, no feature is eligible for Legacy ZDR or HIPAA readiness, except self-hosted Managed Agents under Legacy ZDR. For Managed Agents, read the Claude Managed Agents row under Managed Agents features.